**Q: Can we just send the ZDR link to our whole customer list and let Anthropic sort out who qualifies?**

No. On Claude Platform, a vendor should refer, and send enrollment links to, only the end customers who need zero data retention (ZDR) and are likely to qualify. The application to Anthropic is meant for an end customer that meets all three of these conditions: it's an established company that Anthropic can verify from public records, it has a direct agreement with you, and it uses your product for its own internal business use. Check each customer against those conditions before you send a link.